**Are plus/minus mix-ups really worth worrying about in a financial model? I'd have guessed they were rare.**

According to Anthropic's audit-xls skill, they are extremely common. The skill, part of the earnings-reviewer plugin in the anthropics/financial-services repository, calls them sign convention errors and gives positive versus negative signs for cash outflows as its example. Its whole-workbook checks look at signs in specific places: Claude tests whether working capital changes on the cash flow statement match the balance sheet movements in receivables, payables and inventory, and working capital changes with the wrong sign are on the skill's list of 3-statement model bugs.